`option.WithRequestTimeout()` with any non-zero value prevents the Anthropic Go SDK error `streaming is required for operations that may take longer than 10 minutes`. It has to be passed directly to the client or the request, and the value should be long enough for the response. A timeout on the context has no such effect. An idle connection can still drop with this option set, and the recommended fix is the other one: streaming with `client.Messages.NewStreaming()`.

```go
client := anthropic.NewClient(
	option.WithRequestTimeout(10*time.Minute),
)
```